Who created a thinking block decides how much the Claude API explains when that block fails the preserved-thinking check. For your own organization's blocks, the diagnosis can include the kind of edit, its shape and the first request path that changed. Blocks from elsewhere get the bare fact and no detail. The shape is worded in the vocabulary of `prefix_diff.py`, the script that diffs consecutive requests. These hints arrive as `pattern` and `changed_validated` in the unpublished, changeable response header `anthropic-thinking-prefix-mismatch`.